**Can a Zoom chatbot ask people to fill something in, and if so, how do their answers get back to my app?**

Yes. With the Zoom Chatbot API, a card that the chatbot sends can contain a form, and that form collects user input. When someone submits it, the submission reaches your app via webhook. This is described in the form-submissions example of the team-chat skill, which belongs to the partner-built Zoom plugin in the GitHub repository anthropics/knowledge-work-plugins. The Zoom plugin is a Claude plugin for planning, building, and debugging Zoom integrations, and the example file is at `partner-built/zoom-plugin/skills/team-chat/examples/form-submissions.md`.